# What a Google connector adds to Claude Tag, and where it takes effect

Teams keep much of their working knowledge in Google: plans in Drive documents, figures in spreadsheets, schedules in Calendar, and correspondence in Gmail. Connecting Google Drive, Calendar, and Gmail to Claude Tag lets Claude ground its answers in the team's documents, meaning that a reply can rest on material Claude reads from those services. The connector calls Google's HTTP APIs with a credential that belongs to Claude rather than to any one member.

This shared connector is distinct from a member's personal claude.ai Google connector. The personal one applies in one-to-one DMs, and Claude can use it in a channel for that member's own tasks only after the member allows it.

Two things determine how the shared connector takes effect in a conversation.

The first is the channel. Claude can read from Google in any channel where the connector is on. The first credential added for a service from the **Claude's connectors** tab is on in every workspace and channel as soon as it is saved.

The second is the thread. In a channel where the connector is on, each new thread picks it up automatically, so members don't have to enable or announce anything. An existing thread calls for one extra move, which is to name the service in the request. A member continuing an older discussion about a schedule would write something like:

```text
@Claude use Google Calendar to check today's events
```

Naming Gmail or Google Drive works the same way for email or documents.

Whatever the thread, a connector added through Google sign-in reads only what its Google account can see, and everyone in the channel can ask Claude to read that content.